SFTP trouble on a remote host can block setup of a Claude Desktop SSH remote session in two ways. Turning on `Subsystem sftp` in the host's `sshd_config` is the fix for the first, reported as `[SFTP_UNAVAILABLE]`. The second needs a manual test: running `sftp` against that host from a terminal on the user's device reveals the obstacle, and the error message names settings and files to inspect afterward. That case is `SFTP doesn't start on <host>`, with the code `[SFTP_NOT_STARTED]`.